"Under 3.75 megapixels, so it passes" is the check a developer wrote for a wind-farm monitoring agent running on Claude Opus 5.5 with the computer use tool. Her 2400x1560 capture is 3,744,000 pixels and clears that check, yet it is too large.

For Claude Opus 4.7 and later models, the high-resolution tier, the total limit is 4,784 visual tokens, and 3.75 megapixels is only an approximation of it. The count is `⌈width / 28⌉ × ⌈height / 28⌉`, with each side rounded up. Her capture gives 86 × 56 = 4,816, over the limit. The Claude API rejects an oversized `tool_result` image with a validation error.

The check should count tokens, alongside the 2,576-pixel long-edge limit. In Python:

```python
import math

def fits(width, height):
    tokens = math.ceil(width / 28) * math.ceil(height / 28)
    return tokens <= 4784 and max(width, height) <= 2576
```